`AnthropicOkHttpClient.fromEnv()` builds an Anthropic Java SDK client from the process environment, and the API credentials are not the only thing it picks up. A client created this way also reads the webhook signing secret from `ANTHROPIC_WEBHOOK_SIGNING_KEY`. That secret is the one `client.beta().webhooks().unwrap(...)` uses when it verifies a Claude Managed Agents (beta) webhook.

```java
import com.anthropic.client.okhttp.AnthropicOkHttpClient;

// Reads the signing secret from ANTHROPIC_WEBHOOK_SIGNING_KEY
var client = AnthropicOkHttpClient.fromEnv();
```